**Q: My script treats `session.status_idle` from Claude Managed Agents as "the job is complete." That's safe, isn't it?**

No, check the event's `stop_reason` first. `end_turn` means done. `requires_action` means the session needs an answer from you. `budget_reached` means the session hit its budget, and you have to raise or remove the budget to resume.

If the run began with a `user.define_outcome` event, which supplies a rubric as the definition of done, read the evaluation too. The `span.outcome_evaluation_end` event reports a `result` together with an `explanation`. The possible results are `satisfied`, `needs_revision`, `max_iterations_reached`, `failed` and `interrupted`. Errors have their own event, `session.error`.